**Q: Writing the reporting rules for my first autonomous Claude Fable 5 agent. What should they say about failures, skipped steps and finished work?**

Cover each outcome so that reports on long runs rest on evidence. Claude Fable 5 should report only work that it can back up, say explicitly when something is unverified, show the output when tests fail, mention any step it skipped, and state verified completion plainly. This wording does it:

```text
Only report work you can point to evidence for; if something is not yet verified, say so explicitly. Report outcomes faithfully: if tests fail, say so with the output; if a step was skipped, say that; when something is done and verified, state it plainly without hedging.
```

Precede it with an instruction to check each claim against a tool result from the session.